**Q: I'm new to this. The Claude API gave me a 429 and I'm calling it over plain HTTP. How long should I pause before I try again?**

Check the `retry-after` header on the 429 response. Its value is the number of seconds to wait before retrying, so `retry-after: 20` would mean waiting 20 seconds. In Python, with `headers` holding the response headers:

```python
import time

wait = headers.get("retry-after")
if wait is not None:
    time.sleep(float(wait))
```

The header isn't always there. A 429 caused by reaching your usage tier's monthly spend cap has no `retry-after`, and retries fail until access resumes. The Messages API marks that case with `error.details.error_code` set to `enforced_spend_limit_reached`.